A data scientist is comparing two versions of an expense agent and wants to see, for each lookup, who triggered it. He has been inferring this from token counts.

The Claude Cookbook tutorial on Programmatic Tool Calling (PTC), published November 24, 2025, includes a Python helper that visualizes Claude's message responses:

```python
from utils.visualize import visualize

MODEL = "claude-sonnet-4-6"
viz = visualize(auto_show=True)
```

This utility belongs to the tutorial, which needs Anthropic Python SDK >= 0.72. Its display puts a caller line under each tool call. In the regular tool calling run with claude-sonnet-4-6, every `get_custom_budget` and `get_expenses` call is labeled "Caller: model (direct)", meaning that the model invoked the tool itself. PTC works differently: Claude writes code, and that code calls the tools within the Code Execution environment. Reading the caller line confirms that the baseline's calls came straight from the model.